In-house counsel who have just been served with a subpoena need to know what kind it is, what can be objected to, how to comply and which dates matter. Anthropic's claude-for-legal repository covers this with a skill in its litigation-legal plugin that classifies the document, examines scope, burden and privilege, checks it against existing matters, and drafts an objections framework, compliance plan and deadline calendar for a lawyer to review. That skill is subpoena-triage, invoked as `/subpoena-triage`.